A macOS app built on the Zoom Meeting SDK can enter a meeting as an attendee who joins it or as a host who starts it. Both flows are laid out step by step, together with three guardrails, in the file `partner-built/zoom-plugin/skills/meeting-sdk/macos/examples/join-start-pattern.md` of the GitHub repository anthropics/knowledge-work-plugins. That file belongs to the Meeting SDK skill of the Zoom plugin for Claude, and its title is "macOS Join/Start Pattern".